# Listing Project Attachments in Anthropic's Compliance API

Anthropic's Compliance API includes an endpoint named List project attachments. Its job is to list the files and documents attached to a project. In the API reference it appears on the page titled Attachments, at `https://platform.claude.com/docs/en/api/compliance/apps/projects/attachments`.

## The request

The operation uses the HTTP method GET and the following path:

```
GET /v1/compliance/apps/projects/{project_id}/attachments
```

The path begins with `/v1/compliance`, continues through `apps` and `projects`, and ends in `attachments`. Between the last two fixed segments sits `{project_id}`, a placeholder that the caller replaces with the identifier of the project in question. That value determines whose files and documents are listed.

## The response type

The endpoint's response type is called `AttachmentListResponse`, and it is defined as a choice between two other types:

```
AttachmentListResponse = ProjectFile or ProjectDoc
```

A definition of this kind is often called a union type, meaning that a value takes one of several named forms. Here there are two forms, `ProjectFile` and `ProjectDoc`. Their names parallel the two kinds of attachment that the endpoint covers, which are files and documents. An `AttachmentListResponse` value is therefore either a `ProjectFile` or a `ProjectDoc`.